A chatbot-builder platform serves two thousand small businesses, and all of their traffic reaches Claude through the platform's single organization. The founder fears that one misbehaving customer could draw a safety action that lands on everybody.

User profiles, launched on October 20, 2026, address this. A user profile lets you tell Anthropic which of your end customers each API request is for. If you operate a platform or gateway, or resell API access, a safety enforcement action can then apply to one end customer instead of your whole organization.

The platform works with profiles through the `/v1/user_profiles` endpoints, which the Claude SDK and the `ant` CLI both support. For the chatbot builder, each small business is an end customer, and the platform uses profiles to identify which business each request serves.